Priya has just taken over a commercial team that sells into hospitals and drug makers, and she wants a tool built for that market that keeps watch on her accounts and works with Claude. Browsing the Claude marketplace, she finds Revealed, listed under the tagline "Always-on sales intelligence for healthcare." The listing describes Revealed as an always-on account intelligence layer for commercial teams selling into healthcare and life sciences, which matches Priya's situation: her team is commercial, and her buyers are in both of those fields. To bring Revealed into Claude, she uses the "Add to Claude" button on the listing. The connector requires a Revealed account, so she needs one before it can show her any data.